A federation rule in Claude Platform's Workload Identity Federation can be enabled for one workspace, for several, or for all of them, and this decides what a token exchange must specify. With one enabled workspace, the request can stay silent and the server picks that workspace. With several or all, the workload has to state where the minted token should be scoped. It does so by giving a `wrkspc_...` ID, either in the `workspace_id` field of the request to `POST /v1/oauth/token` or through the Anthropic SDK variable `ANTHROPIC_WORKSPACE_ID`.